How should a veterinary clinic's scheduling assistant rebuild its conversation history after checking open appointment slots? Its developer wrote a small converter that copies pieces of Claude's reply into a custom format and reconstructs them later. Since then, the Claude API has rejected the request that follows each tool call with a 400 `invalid_request_error` saying that `thinking` or `redacted_thinking` blocks in the latest assistant message cannot be modified.

That message means the application is changing the assistant's thinking blocks on their way back. The fix has two steps, in this order:

1. Send the entire assistant message back unchanged.
2. Append the `tool_result` block, which holds the output of the tool, here the open slots.

For the scheduling assistant, this means keeping the assistant message exactly as the Claude API returned it and resending that copy instead of the reconstructed one.